A startup runs one agent service in TypeScript and a second one on the Python Claude Agent SDK, pinned to version 0.1.6. For the Python service, the backend lead wrote a wrapper that catches the case where the chosen model is unavailable and reruns the job on a different model.

Fallback model handling in the SDK addresses this case. A fallback model is a substitute for the primary model, the one a session normally uses. Version 0.1.7 of the Python SDK added automatic fallback model handling for improved reliability and for parity with the TypeScript SDK. When the primary model is unavailable, the SDK automatically uses a fallback model.

The lead raises the pin to 0.1.7 or later:

```bash
pip install "claude-agent-sdk>=0.1.7"
```